**OAuth app lifecycle activity types in the Claude Compliance API**

`platform_oauth_app_created`, `platform_oauth_app_updated` and `platform_oauth_app_revoked` are the three activity types with which the Claude Compliance API feed, `GET /v1/compliance/activities`, follows an OAuth app through its life. They record, in turn, that an app was created, that it was updated, and that it was revoked. Every one of them has a required `oauth_app_id` field containing the tagged ID of the app concerned.